A retired engineer has staked tokens on Akash and follows the network's votes as a hobby. He wants Claude to help him review his staking position, the validators and the current proposals without opening several different sites.

Akash is part of the Cosmos protocol group in the BlockchainQuery plugin, together with Osmosis, Pocket and 10+ more networks. BlockchainQuery, available in the Claude marketplace, lists six Cosmos tools:

```
cosmos_get_balance
cosmos_get_staking
cosmos_get_validators
cosmos_get_transaction
cosmos_get_governance
cosmos_get_block
```

Three of them line up with his interests by name: `cosmos_get_staking`, `cosmos_get_validators` and `cosmos_get_governance`. In BlockchainQuery's tool list, Cosmos is the only protocol whose tool names mention staking, validators or governance. The other three Cosmos tools are named for balances, transactions and blocks. The plugin is free and asks for no API key.